Whether the entries in an iPhone or iPad widget made by Claude survive depends on what the widget relies on. If it uses neither location nor a connected app, and neither a chat nor a scheduled task supplies its content, the entries are kept until the person switches back. If any of those four applies, the entries are erased. The event in question is a switch to another Claude account or organization, and the widgets are a beta on the Pro, Max, and Ultra plans.